**Two misleading readings of 100% in QuickBooks reports, compared**

The QuickBooks report traps file in Anthropic's Small Business plugin describes two separate situations in which a figure of 100% looks like a fact about the company and is not.

| | Product report | Empty cost of goods sold (COGS) |
|---|---|---|
| Where it shows | `% of Sales` in `qbo_accounting_get_sales_by_product_summary` | Gross margin, when `totalCogs` is 0 |
| What is missing | Revenue booked without product detail | Costs booked to an operating expense account |
| What 100% really reflects | All of the rows returned | No costs recorded as cost of goods |

**The product case.** Trap 5 explains that the sales-by-product call can capture just part of a company's income, because deposits, journal entries and café takings carry no product detail and so stay hidden from every product-level view. In the file's example ledger the report covered 3.8% of the income on the profit-and-loss report for the same quarter. The payload gave no notice of this, and `% of Sales` still read `100.0%`.

**The COGS case.** Costs posted to an operating expense account never reach `totalCogs`, so gross margin can show as 100% for a business that plainly has costs. When `totalCogs` is 0 and expenses are not, skills are told to say that the books have no cost-of-goods split and to leave the 100% margin unreported.

**How the file links them.** A margin analysis, price recommendation or board-facing "top products" section built on a small slice of revenue, and presented as if it described the whole company, is in the file's words "the same error as a 100% gross margin, arriving by a different door."